**Is `sec` in the Hardware Buddy status ack how my device reports that the link is encrypted?**

It is. The Claude desktop app sends `{"cmd":"status"}` to a Hardware Buddy device, and the device replies with a status ack that holds a `data` object. Once the Bluetooth LE link is encrypted, put `"sec": true` in that object:

```json
{
  "ack": "status",
  "ok": true,
  "data": {
    "name": "Clawd",
    "sec": true
  }
}
```

A device that doesn't bond has two options: send `false` for `sec`, or omit the field. The desktop app supports both encrypted and unencrypted devices.